**Routing a conversation to another model mid-way**

A router that moves a cached Claude API conversation to a different model keeps nothing: the tools, system and messages caches all have to be written again. Dropping one tool from the request's top-level list, adding one, or merely swapping their order has the same effect. No other change is this costly regardless of which Claude model is in use. Model switches and tool-definition changes are the only universal causes of a full prompt-cache rebuild.